**Decision guide: sorting and trimming findings from a TRES Finance report**

The tres-report-analyzer skill, part of the TRES Finance plugin for Claude Code, tells Claude how to summarize an XLSX report exported from TRES Finance. Its findings format has four categories, and these questions show where a given finding belongs.

*Is it a failed check, a large discrepancy, missing data or a failed sync?* The skill calls these red flags.

*Is it a headline number for the report?* Total value, count and gains/losses belong under key metrics.

*Is it one of the largest transactions, a top holding or one of the biggest movers?* These go under notable items, which the skill describes as "things worth knowing".

*Is it something specific that the user should investigate or fix?* That is an action item.

Two further questions decide how much of the sorted material reaches the user.

*Has the user asked for more detail?* If not, the skill tells Claude to keep the total response under 500 words. A request for more detail lifts that limit.

*Are there many findings?* In that case Claude is told to prioritize the top 5. The remainder is acknowledged with a mention of "N more items", where N is the number left out, and the user can ask about them. When an analysis turns up eight findings, for example, the summary would cover five and mention 3 more items.